To make `docker ps` easier to read, a translation agency's developer once gave each container a fixed `container_name`. Now she wants to update the link between Claude and the agency's glossary tools while translators keep working.

For an MCP tunnel in Claude Enterprise on one Docker Compose host, the no-gap change runs a second Compose project beside the first. It places two rules on `docker-compose.yaml`. The only services allowed are `setup`, `mcp-proxy` and `tunnel-client`, and the file must have no `name`, `networks`, `ports`, `container_name` or named volume. Her file breaks the second rule, so as it stands the change goes out with a gap, from the deployment directory:

```bash
docker compose stop tunnel-client &&
  docker compose up -d --force-recreate mcp-proxy tunnel-client &&
  sleep 5 && docker compose logs mcp-proxy
```

A clean file isn't enough alone. The tunnel must also be below its tunnel client limit, and the MCP servers must not use the first project's Docker network.